**Q: I'd like to look at the official repo for the React hooks package for Zoom Video SDK. Where is it on GitHub?**

The official GitHub repository for the `@zoom/videosdk-react` React SDK is `zoom/videosdk-react`, under the `zoom` account. The package provides custom hooks and components for integrating Zoom Video SDK into React apps. The Zoom plugin's React hooks reference installs it from a v0.0.1 release tarball in that same repository, after installing the core `@zoom/videosdk` package:

```bash
npm install @zoom/videosdk
npm install https://github.com/zoom/videosdk-react/releases/download/v0.0.1/zoom-videosdk-react-0.0.1.tgz
```

Its prerequisites are React 18+ and a Zoom Video SDK account with credentials.